**We don't pay for a regulatory feed. I figure regulatory-legal is useless until we buy one and set up a Federal Register connector. True?**

Neither step is required. According to the cold-start-interview skill of the regulatory-legal plugin (`anthropics/claude-for-legal`), the Federal Register API is a free public endpoint that is always available and needs no MCP connector. The skill says the plugin's core features work with free feeds, meaning the Federal Register API, and file access alone. Federal Register plus manual paste covers US federal coverage, and pasting material in by hand always works. What a paid feed provider adds, once connected, is enrichment and alert import.